**Creative-tool connectors for Claude differ by tool**

The creative-tool connectors for Claude, which link Claude to outside creative software, do not share one fixed function. In the words of the Claude changelog, "What each one does depends on the tool." That applies across Ableton, Adobe for creativity, Affinity by Canva, Autodesk Fusion, Blender, Resolume Arena and Wire, SketchUp, and Splice. As an example, the Splice connector searches a catalog of royalty-free samples, while the Autodesk Fusion connector creates and modifies 3D models in conversation, with a Fusion subscription.